The weekly maintenance example in the Claude Code Action solutions guide (`docs/solutions.md`) grants four write permissions: `contents`, `issues`, `pull-requests` and `id-token`. It checks out the repository with `actions/checkout@v6` at `fetch-depth: 0`. Through `claude_args`, it allows the `Read` tool and Bash commands for `npm`, `gh issue` and `git`.

```yaml
permissions:
  contents: write
  issues: write
  pull-requests: write
  id-token: write
steps:
  - uses: actions/checkout@v6
    with:
      fetch-depth: 0
```

```yaml
claude_args: |
  --allowedTools "Read,Bash(npm:*),Bash(gh issue:*),Bash(git:*)"
```